**So for a big spender who just left one star, the review-reputation example recommends phoning them over sending an email?**

Correct. The worked example for the review-reputation skill, in the small-business plugin of Anthropic's knowledge-work-plugins repository, makes that suggestion about Dana R., a quiet customer of the sample business Okonkwo Mechanical with USD 9,140 in lifetime spend and a one-star Google review dated Jul 12. When it asks owner Ray Okonkwo which win-back approach he wants, it adds: "For Dana I'd suggest the call rather than an email. She spent USD 9,000 with you and just left a one-star — an email reads as a mailing list." The call is a suggestion among three options, alongside an offer or a personal note with no offer, and Ray chooses the call for Dana.